A recipe chatbot written in PHP switched its streamed Claude call to `$client->beta->messages`, and its text-printing branch stopped matching events. The loop still uses the imports and check written for the non-beta client:

```php
use Anthropic\Messages\RawContentBlockDeltaEvent;
use Anthropic\Messages\TextDelta;

if ($event instanceof RawContentBlockDeltaEvent && $event->delta instanceof TextDelta) {
    echo $event->delta->text;
}
```

Those classes belong to streams from `$client->messages`. In the Claude PHP SDK, a stream on `->beta->messages` uses a separate family of classes for events and deltas (the incremental pieces of content). Their names carry a `Beta` prefix, and they live in the `Anthropic\Beta\Messages` namespace.

The fix is to import the `Beta`-prefixed event and delta classes from `Anthropic\Beta\Messages` and use them in the `instanceof` checks. If the chatbot also assembles a final message from that stream, it creates the accumulator with `MessageAccumulator::forBetaMessages()`.